Avishay Bikowsky, Product Manager at Qodo, gave this assessment in Anthropic's customer story on his company: "Claude's ability to reason deeply and respect organizational constraints makes it a strong foundation for enterprise-grade development." Qodo uses Claude to review, test and validate code. The remark names no particular model version, and it accompanied a description of the further uses Qodo saw for Claude, such as automated refactoring at scale.